The Raw Audio Capture example in the Zoom plugin, from Anthropic's knowledge-work-plugins repository, describes how much data each raw audio callback of the Zoom Video SDK for Windows carries. It says the buffer size per callback varies. The typical range it gives is 640-1280 bytes, which amounts to 20-40 ms of audio in each call.